**My agent runs on a mid-tier model and does fine until the one hard decision in a task. Do I have to move everything to the biggest model?**

No. Claude Managed Agents (beta header `managed-agents-2026-04-01`) has an advisor for this case. An advisor is a second, more capable model that your working model can consult in the middle of a turn, for example `claude-sonnet-5-5` doing the work with `claude-opus-5-5` advising. You skip the expense of running every turn on the most capable model. You also skip writing your own escalation layer, which would otherwise have to spot the hard case, package up the context, call a bigger model and splice the answer back in. Advisor tokens are billed on top of the working model's tokens.